**Which limit causes `Argument list too long` in a runner wrapper**

`Argument list too long`, when it stops a wrapper script on a Claude Code self-hosted runner at session start, comes from a Linux cap on each single argument: 32 memory pages, which is 128 KB with the usual 4 KB pages. A wrapper is the script the runner starts in place of the Claude Code binary in a self-hosted environment (public beta on Team and Enterprise plans). The number that `getconf ARG_MAX` prints, often 2 MB, does not describe this cap. It is a separate limit covering all arguments and the environment together.